Arca Life Sciences is another name for the Claude marketplace plugin titled Arca FDA, Trials & PubMed. According to its listing, it searches public records of three kinds: regulatory, clinical and scientific. The plugin is free to use. A person does not have to create an Arca account or supply an API key before running searches with it.